**Q: I'm new to this. My shopping agent is getting the flow that builds multi-step plans for customers, and I have no idea what to test. What does Anthropic's plugin suggest?**

That flow is called `planning-goals`, and the `/add-commerce-flow` command of the commerce-builder Claude Code plugin (repository anthropics/commerce-agents) names three behaviors for its starter eval cases. First, the plan should render in `present_plan`, one of the flow's presentation tools, which the case checks with `ui_components`. Second, the fan-out searches the agent makes should fit within `max_tool_calls`. Third, the budget should hold across the steps of the plan. The command has Claude write these cases into your project's `evals/` directory, using ids from your own catalog.